A bootcamp instructor, Dana, has twenty students installing Claude Code on Windows laptops. Some used PowerShell, others used CMD, and a few needed several attempts after pasting a command for the wrong shell. She has been walking from desk to desk reading installer output to guess who succeeded, and she wants one test that everybody can run.

Claude Code has a check that applies whichever installer was used. Each student opens a new terminal, not the one where the installer ran, and types:

```text
claude --version
```

A working install prints a version number, for example:

```text
2.1.211 (Claude Code)
```

That number is only an example, so Dana tells the class to look for a version line of this shape and raise a hand if they don't see one.